**`tool_reference` blocks need a finished tool**

`tool_reference` blocks are the exception to how content works with async tools on the Claude Messages API. A running result (`status: "running"`) and a late result (a further `tool_result` for the same call) accept whatever any `tool_result` block accepts, but neither may contain a `tool_reference` block. To return such blocks, let the tool finish first. Then send them in one final result, and make that result the first one that the call receives.